A podcast network wants an agent to draft show notes once a week, and the producers warn that they will change their minds about the setup. The developer's first plan is an admin script that throws the recurring job away and builds a new one for every change.

Scheduled deployments in Claude Managed Agents (beta), which run an agent on a recurring cron schedule, have separate operations for creating and for editing:

```
POST /v1/deployments                    CreateDeployment
POST /v1/deployments/{deployment_id}    UpdateDeployment
```

The first request creates the scheduled deployment. The second updates the configuration of an existing one, addressed by its `depl_` ID, and it uses `POST` as well. In the Python and TypeScript SDKs these are `client.beta.deployments.create` and `client.beta.deployments.update`. Raw HTTP requests need the header `anthropic-beta: managed-agents-2026-04-01`; the SDK adds it automatically.